A statistician advising a state program asks whether a language model picks which providers get flagged in a claims screen. She also wants to see how raw hits turn into a ranked list.

In the fraud-detection skill of Anthropic's anthropics/healthcare repository, detection involves no model. The deterministic sweep runs all detectors with zero model calls and takes three arguments: the claims database, the rule-set quarter (such as `2026q3`) and the line of business (`medicare` or `medicaid`).

```
scripts/screen.js <corpus.duckdb> <quarter> <lob>
```

Each detector is one deterministic module named `scripts/dNN-*.js`, and all of them share the same Finding shape. `scripts/pipeline.js` carries the results through a set sequence: run → gate → roll up → rank → `referrals.json`. The gate, `scripts/gate.js`, recomputes every cited number and drops findings that are uncited or don't reproduce.